Organization-level enforcement is how HIPAA readiness works on the Claude API: it applies to the organization as a whole. The same organization therefore cannot be used for both HIPAA and non-HIPAA workloads, because the non-HIPAA ones might get a `400` error. Workloads that do not require HIPAA readiness belong in a separate organization.